To finish configuring a dance studio's class-reminder writer, a PHP developer needs the workspace ID, the value starting with `wrkspc_`. He holds `roles/claude.user` on the project and goes looking for a dashboard to sign in to, without success.

On Claude Models on Google Cloud (Anthropic managed), the Claude Console is reached from the Google Cloud console, and among the predefined roles only `roles/claude.admin` can open it. `roles/claude.user` and `roles/claude.viewer` can't. The workspace ID sits in the Console under Settings > Workspaces, so he has to ask a colleague who has Console access.

He shouldn't count on Admin API scripts to fill such gaps, because most of the Admin API isn't offered on this platform. Where a task can be done either in the Console or through the API or the `ant` CLI, the API or `ant` is the route to use.